**Questions and answers on tres-recon-gaps**

*What is it?* It is the skill for reconciliation gap resolution in the TRES Finance plugin for Claude Code, which appears in the anthropics/claude-plugins-community repository on GitHub. The skill produces a standalone HTML dashboard titled "Reconciliation Gaps".

*What is on the page?* A sticky header carries the logo and a refresh timestamp. After it come a title row, 5 summary metric cards, a toolbar with a search input, 3 selects and an item count pill, and collapsible asset groups that each contain a table. There are also modal overlays for plug and auto-fill, plus a toast notification in the bottom-right corner.

*What does the timestamp show?* It gives the time at which the page was loaded.

*How do gap figures differ from balances in the table?* Fiat gap and Token gap values are signed and colored blue or red. On-chain and Calculated balances have no sign and are dimmed.

*How are pending transactions flagged?* The Pending txs column shows an amber badge when the number exceeds 0. Otherwise the cell holds "—".

*Can a wallet address be copied?* Yes. The short address sits below the wallet name, and clicking it copies the address and shows a toast.

*How does a user ask for a gap-fill rule?* The dashboard supplies a self-contained, one-line Auto-fill prompt asking Claude to create a rule with a daily interval:

```
Please create an auto gap-fill rule for wallet "<name>" (<short-address>), asset <symbol> on <platform>, with a daily interval.
```